Cost levers on the Claude API fall into two named classes, each with a fixed membership.

- **Tradeoffs:** budgets, effort, model choice and multi-model architectures. These exchange cost for intelligence.
- **Free wins:** prompt caching, input-token hygiene, loop hygiene, output-token hygiene and batch processing. These lower what a project pays while output quality stays where it was.

A prompt audit counts as part of input-token hygiene and is therefore a free win. The class of a lever tells a developer whether quality is at stake in applying it.